**Endpoint security blocking Git Bash for Claude Code**

AppLocker, EDR agents, and Group Policy software restriction policies can get in the way of Claude Code using Git Bash on Windows. The fix belongs to your IT team: the endpoint protection policy needs to allowlist `claude.exe` plus its child processes, among them `cmd.exe` and `bash.exe`. Suspect this cause after ruling out the simpler ones, meaning the configured file exists and is named `bash.exe`, `sh.exe`, `bash`, or `sh`, but Claude Code still won't use the path set in `CLAUDE_CODE_GIT_BASH_PATH`.